**Working with shared-drive files through the Drive API**

Getting, updating, copying, deleting or downloading a file that lives in a shared drive calls for one extra parameter in the Google Drive API v3. Exporting is different: the `files.export` method has no such parameter, so it is left off there. The google-drive-api skill in the claude-tag-plugins repository's google-drive plugin names the parameter for the other five per-file calls as `supportsAllDrives`, set like this:

```
supportsAllDrives=true
```